An agent that receives `does not support tool types: computer_20251124` with HTTP 400 is sending a computer tool that its model rejects. The affected cases are Claude Sonnet 5.6, Claude Opus 5.6, Claude Opus 5.5 on the Claude API, and, outside Amazon Bedrock, Claude Mythos 5.2 and Claude Fable 5.2. Migration means dropping the beta header, the `name` field and the display size, then changing the agent loop to handle member tool calls. The tool entry becomes `computer_toolset_20260801`:

```json
{"type": "computer_toolset_20260801"}
```